A JWT signed with `HS256`, `HS384` or `HS512`, or marked with the algorithm `none`, cannot be exchanged through Workload Identity Federation on Claude Platform. Neither can one whose header omits the key ID or names a key absent from the issuer's JSON Web Key Set. Acceptable signatures are asymmetric: RS256, RS384, RS512, PS256, PS384 and PS512 for RSA, and ES256, ES384 and ES512 for ECDSA. The header field holding the key ID is `kid`, and the JWT itself travels in the request's `assertion` field.